Before a quarterly planning meeting, a product manager named Ifeoma is asked whether anyone uses the plugin her team published in Anthropic's directory. So far she has been guessing from GitHub stars and the occasional support email, which say little about how often the plugin runs or fails.

The developer portal reports this directly on the **Usage** tab of a published plugin. Ifeoma goes to claude.ai/directory/manage, opens the plugin from **Submissions**, and looks at that tab, which shows installs, versions, runs, and error rates.

Those figures match the questions she has to answer. Installs show how much the plugin has been picked up, runs show whether it gets used, and error rates show how often something goes wrong. She can bring those numbers to the meeting in place of her estimate.